A function decorated with `@tool`, the Agent SDK's Python decorator for custom tools, has two signature requirements. It must be defined with `async def`, and it must take exactly one argument, a `dict`. The single dict is required because the SDK passes tool inputs in that form. Anthropic's agent-sdk-workshop shows the signature and how the inputs are read:

```python
async def send_slack_message(args: dict) -> dict:
    channel = args.get("channel", "")
    message = args.get("message", "")
```